SigV4 signing with AWS IAM remains an authentication method when an integration moves from Amazon Bedrock to Claude Platform on AWS. Two commercial arrangements carry over as well: AWS continues as the invoicing party, and AWS commitment retirement is unchanged. One billing detail is different, though. Bedrock is billed as a native AWS service, while Claude Platform on AWS is billed through AWS Marketplace.